A QA engineer at an insurance firm checks a chatbot by matching its replies word for word against reference answers. Good replies keep failing because they use a bullet list or add a helpful sentence.

Grading by a Claude judge model, as in the end-to-end evaluation of the Claude Cookbook guide "Retrieval augmented generation" (July 2, 2024), fits this problem. In the recorded run, Claude 3.5 Sonnet graded on substance rather than wording. It marked a generated answer correct when the answer kept the critical information and did not contradict the reference, called the Correct Answer. Different phrasing, added detail and omitted supplementary details were all accepted.

The leniency had a limit: an answer missing a critical piece of information was marked incorrect. To apply the method, the engineer gives the judge both answers and has it check for missing critical points and contradictions.